**Q: I'm new to Whimsical and only signed up for the free account. I think that's enough to use it with Claude, but can someone confirm?**

Yes, a free Whimsical account is supported. The Whimsical plugin's page in the Claude marketplace says: "Connect with your Whimsical account. A free account is supported." A Whimsical account is how the plugin is used, so you do need one to connect, and yours qualifies. After connecting, the diagrams and docs you create through Claude are saved in your Whimsical workspace, and you can search and edit that workspace from the conversation.